A veterinary clinic handles client questions in a help-desk program that few other businesses use. The practice owner looks through the tools that Anthropic's small-business plugin lists, does not see it, and wonders whether the clinic is shut out.

The plugin's `shared/connector-neutrality.md` file has a table of connectors, the links to outside tools, grouped by category. A connector that is not in that table is reached through `build-connector`. It works in a set order: it checks the connector directory first, and otherwise it connects through Zapier.

Arriving by this route does not lower a tool's standing. The file says, "Once connected, it joins its category as a peer." If the clinic's help-desk program gets connected, it would sit in the support category alongside Zoho Desk, and no skill may describe either one as the default or the lesser path.